An `isolation: worktree` subagent in Claude Code can have its file edits refused when its worktree lies outside the working directories. The fix is adding a working directory, and because `/add-dir` accepts only a directory that exists, you name `.claude/worktrees` at the repository root. The same remedy covers an `autoMemoryDirectory` chosen in repository settings, and a directory listed under `additionalDirectories` solely in `.claude/settings.json` or in `.claude/settings.local.json` (unless git reports the latter as untracked). All three refusals come from `permissions.blockWritesOutsideWorkingDirectories`, available in Claude Code v2.1.314 or later.